A running result, in async tools for the Claude Messages API, is a `tool_result` block that sets `status: "running"`. Used as the first answer to a custom tool's call, it makes the call async, so later requests can deliver more results under the same `tool_use_id`. No other kind of first result does this. If the first result leaves out `status`, the API treats it as final whatever its `content` says, and the call was never async.